Shortening one delay in a Claude API workload is the goal, but the user has also capped a different delay they keep an eye on. That cap gets no separate method of judgment: it is held to the test already written for the quality bar. It is recorded in advance, next to the main wait and the chosen percentile. Together these make up rule 1, "the wait and the percentile", among the five decision rules of a measured latency search, which weighs many changes on an eval.